Readiness and Users are two pages in the admin view of a Claude for Government organization. Readiness, under Settings, lists what blocks members, covering required steps and optional items such as Assign seat tiers to members. Users lists every member with their role, seat tier, usage against the five-hour and seven-day limits, and last login.